# Briefing: What the `sandbox` Property Covers in Claude Code Settings

**Scope.** In Claude Code settings, the `sandbox` property applies to one tool, `Bash`. The README of the `examples/settings` folder in the anthropics/claude-code repository lists what falls outside it:

- other tools, such as Read, Write, WebSearch, WebFetch and MCPs
- hooks
- internal commands

**The example built around it.** `settings-bash-sandbox.json` requires the Bash tool to run inside a sandbox, and it blocks permission `allow` / `ask` / `deny` rules defined by users or projects. In the README's comparison table it has no mark for blocking hooks or for denying the web fetch and search tools, and the sandbox reaches neither of those. It also differs from `settings-lax.json` and `settings-strict.json` in leaving plugin marketplaces unblocked and `--dangerously-skip-permissions` not disabled. Like those two files, it is a community-maintained snippet that may be unsupported or incorrect.

**Sandboxing in the HIPAA pair.** For an organization that has the HIPAA configuration applied, the same folder holds `settings-hipaa.json` and `managed-mcp-hipaa.json`. They form a fuller `managed-settings.json` and `managed-mcp.json` pair in which sandboxing is one of four elements, alongside local data retention, credential protections and a network allowlist. The reasons for each choice, and the edits needed before deployment, are in `README-hipaa.md`.

**Reference.** All available managed settings are documented in full at https://code.claude.com/docs/en/settings.